**What's a clean way to route Claude's text editor tool calls to the right file operation in Python?**

Read the command from the call's `input` and branch on it with a `match` statement. For the Claude API's text editor tool (`str_replace_based_edit_tool`), a skeleton handler looks like this:

```python
def handle_editor_tool(tool_call):
    input_params = tool_call.input
    command = input_params.get("command", "")
    file_path = input_params.get("path", "")

    match command:
        case "view":
            # Read and return file contents
            pass
        case "str_replace":
            # Replace text in file
            pass
        case "create":
            # Create new file
            pass
        case "insert":
            # Insert text at location
            pass
```

Here `tool_call` is a `tool_use` block from a Messages API response. Both `command` and `path` are read up front, with an empty string as the fallback, and all four commands carry a path. Replace each `pass` with your own logic: return contents for `view`, swap text for `str_replace`, write a new file for `create`, and add text at a location for `insert`.